`importThirdPartyHistoryIntoOrgUUID` is the key that turns on Claude Desktop's migration from a cloud provider, such as Amazon Bedrock, to Claude Enterprise. On Linux, an administrator puts it in the root-owned `/etc/claude-desktop/managed-settings.json`, at the top level of the object that already exists there, beside the other keys. Its value is the Organization ID, written without braces and in quotation marks as a JSON string. The second key below, `forceLoginOrgUUID`, is optional and makes the app block Claude accounts that aren't in that organization.

```json
{
  "importThirdPartyHistoryIntoOrgUUID": "YOUR-ORGANIZATION-UUID",
  "forceLoginOrgUUID": "YOUR-ORGANIZATION-UUID"
}
```